Joining a company's Claude Team or Enterprise plan doesn't force an immediate decision about the Claude account you created yourself, provided your admin hasn't claimed it. One email address can hold both your personal account and your organization account, and you hop from one to the other through your name or initials at the lower left. If you decide to move your personal work over some other day, Settings > Account is where to begin. The choice that preserves this arrangement, with the personal account untouched, is labeled Keep both accounts.